**Reading the status lines of Claude Managed Agents**

Agents built in the Claude Console's visual builder belong to Claude Managed Agents, so the status of that feature governs them. Four lines describe it.

*Release stage.* Managed Agents is a beta feature, and the Console agent builder is in beta too, on every model. Beta headers give access to experimental features and new model capabilities before these join the standard API. The header that Managed Agents requires has the value `managed-agents-2026-04-01`.

*Platforms.* Two platforms support Managed Agents: the Claude API and Claude Platform on AWS. The status is beta on both.

*HIPAA.* The feature is not eligible for HIPAA, and the same holds for all of its sub-features. A workload that depends on HIPAA eligibility should therefore not be built on Managed Agents.

*Zero data retention (ZDR).* Managed Agents is not ZDR-eligible, with a single exception: self-hosted Managed Agents under Legacy ZDR. Sessions are stateful resources, and a session's transcript persists until the developer deletes it.

The two data handling lines differ in shape. ZDR has one narrow exception, while the HIPAA line has none. Both lines apply to the same three endpoints:

| Endpoint | ZDR | HIPAA |
| --- | --- | --- |
| `/v1/agents` | Not eligible (exception above) | Not eligible |
| `/v1/sessions` | Not eligible (exception above) | Not eligible |
| `/v1/environments` | Not eligible (exception above) | Not eligible |